**Our build image is pinned to an older Rust toolchain. How old can it be and still support Anthropic's SDK?**

The floor is Rust 1.94.1. The Anthropic Rust SDK, the beta library for calling the Claude API from Rust, requires that version or any later one, so an image pinned below 1.94.1 has to be upgraded first. There is a second detail to know when you copy examples: the code samples in the SDK's documentation target the latest stable Rust release, not the minimum supported version. The requirement of 1.94.1 describes the SDK, while the samples assume a current stable compiler.